**Decision guide: filtered or unfiltered listing for project sessions**

The Compliance API endpoint `GET /v1/compliance/apps/sessions/remote`, open to Claude Enterprise organizations, lists remote sessions, including those in the new projects experience. You can call it with no project filter, or with 1–10 `project_ids[]` values taken from List projects. The filter works only for projects whose `is_coordinated` is `true`. Choose according to the sessions you need.

| You need | What to expect |
| --- | --- |
| Sessions begun before the Compliance API covered these projects for your organization | Use `project_ids[]`. The unfiltered list omits them. |
| Sessions begun before November 13, 2026 | Either form of the request can leave them out. |
| Scheduled task runs inside the project conversation or a thread | The filter returns them. |
| Scheduled task runs with their own session | The filter can return them if they started on or after November 24, 2026. The unfiltered list omits the Claude Code ones. |
| Sessions moved in from a classic project | The filter returns most of them. |
| Sessions that a project session starts for a user | The filter doesn't return them, except threads on a user's machine. |

Two consequences affect client code. First, filtered results can mix `product_surface` values, the field naming the product that created a session. Own-session runs and moved-in sessions retain their original value, for example `cowork_remote`, and a Claude Code scheduled task run shows `null`. Discarding everything other than `claude_projects` would drop those entries.

Second, the project's `chats_count` excludes the same sessions that the filter excludes in the last table row. Comparing filtered results against that number won't reveal the sessions a project session started for a user.